Residents report road damage through a town's app, where Claude marks each report as needing a same-day crew or not. The developer has two candidate prompts. One sends crews to more minor cracks; the other overlooks a few deep potholes. She has been trying to pick between them herself from a blended score.

The choice belongs to the roads manager who owns the app, and the eval report can put it in front of him. In an eval built with `/claude-api build-eval`, each cell of the confusion matrix, which sorts results into correct flags, missed cases, false alarms and correct passes, gets its own column. Separate columns make the tradeoff between variants visible, so the owner can decide which side of it he cares about: fewer wasted trips or fewer missed hazards.

This layout requires a dataset with labeled positive and negative cases.